**Chatting with Claude during a forty-minute build**

Marcus builds firmware, and a full compile takes about forty minutes. His workaround has been to run it in a second terminal and paste the results back, so that he can keep asking Claude questions in the meantime.

Background code in Claude Code's Code Mode fits this need. Code Mode is an experimental feature, off by default, in which Claude writes JavaScript that makes tool calls. When that code runs in the background, Marcus can keep talking to Claude, and the code can run for up to two hours. When Claude waits for the code instead, it stops after ten minutes, which is too short for his build.

The permission mode decides which behavior he gets. For background code, he starts the session in auto or `bypassPermissions` mode. With Code Mode on, this command starts a session in auto mode:

```bash
claude --permission-mode auto
```